**Where did `LegacyAPIResponse` go?**

*Our helpers annotate raw responses from the `anthropic` Python SDK as `LegacyAPIResponse`. On 1.x the import no longer resolves. Was it moved somewhere?*

The class was removed in 1.x, so every import and type annotation that names it has to change. Search for `LegacyAPIResponse` and also for `_legacy_response` to find those references.

Fixing annotations covers only part of the job. Search for `with_raw_response` too, which marks the raw-response call sites, and review each one as part of the 0.x to 1.x upgrade. Running `pyright` or `mypy` with 1.x installed is a useful cross-check, since a type checker flags nearly all of the required edits. Repeat the searches when you finish to verify the result.